# Questions and answers: WebSocket and URL entries for MCP servers in Claude Code

**My Model Context Protocol (MCP) server's endpoint starts with `wss://`. Can I use `claude mcp add --transport ws`?**

No. The `--transport` flag doesn't accept `ws`. A `wss://` endpoint is a WebSocket server, which holds a persistent bidirectional connection, and Claude Code takes its configuration from `.mcp.json` or from `claude mcp add-json`:

```bash
claude mcp add-json socket-server \
  '{"type":"ws","url":"wss://mcp.example.com/socket","headers":{"Authorization":"Bearer YOUR_TOKEN"}}'
```

WebSocket authentication is header-only. Use HTTP instead if you need OAuth.

**The JSON I copied from another client has only a `url`. Why does it fail?**

An entry without a `type` field is read by Claude Code as a stdio server, which is a local process. A `url` entry missing its `type` therefore fails. Repair it before adding the server.

**Which `type` value do I add?**

Match the endpoint with `"type": "http"`, `"type": "sse"`, or `"type": "ws"`. The example above uses `"ws"` because its URL is a `wss://` address.

**What name does the server get?**

In another client's `mcpServers` block, each entry sits under a key, and that key is the server name in Claude Code. An entry keyed `socket-server` is added as `socket-server`.

**What if the key is something like `socket.server`?**

The period is outside the allowed set of letters, numbers, hyphens, and underscores. Choose a name built only from those characters, such as `socket_server`, and pass it to `claude mcp add-json`.